Developers who use Claude Code and want an official plugin for Convex, one made by Convex, can find it in the Claude plugin marketplace on claude.com. The listing credits Convex as the maker and describes the package as the "Official Convex plugin for Claude Code". Its title in the marketplace is simply Convex.